The alts-brief skill is part of Claude for Financial Advisors, a plugin of workflows for advisors in Claude Cowork. Ahead of a review, it prepares a meeting-ready brief on alternative investments ("alts"). The subject of the brief can be a client, a household, an IRA, a trust, or a named account. To build it, alts-brief pulls the alts book from the alts platforms iCapital, Addepar and CAIS.